Troubleshooting a 400 response that appeared right after caching was switched on for a whole Claude request starts with three checks. Look at the final block: does it carry an explicit `cache_control` with a TTL, or cache lifetime, other than the request-level one? Count the block-level breakpoints: are all 4 slots taken? Confirm the destination: is it Amazon Bedrock (`bedrock-runtime`)? A yes to any question explains the rejection, since each of these conditions conflicts with automatic caching, the mode requested through a top-level `cache_control` field in the Messages API.